An #on-call channel is Anthropic's example of where shared connectors matter in Claude Tag, the beta product that adds Claude to Slack channels. Shared connectors are those an admin attaches to the channel. With shared connectors set up to the runbook, monitoring tools and deployment history, Claude can help with CI triage and response, identifying issues and helping to remediate them even after work hours.